Get Organization Webhook Endpoint in the Claude API can be called with curl. The command puts the endpoint's ID in the URL path and sends three headers: the API version, the required beta header `webhooks-2026-10-07`, and the API key as a bearer token. The operation is in beta and returns `404` until Anthropic turns organization webhook endpoints on for the organization.

```bash
curl https://api.anthropic.com/v1/organizations/webhooks/$WEBHOOK_ENDPOINT_ID \
    -H 'anthropic-version: 2026-10-21' \
    -H 'anthropic-beta: webhooks-2026-10-07' \
    -H "Authorization: Bearer $ANTHROPIC_API_KEY"
```